**Machine-to-machine and enterprise authorization in MCP**

For machine-to-machine authentication in the Model Context Protocol (MCP), the extension to use is OAuth Client Credentials, which brings the OAuth 2.0 client credentials flow. Where an enterprise environment needs centralized access control, the matching extension is Enterprise-Managed Authorization. Both are Stable, meaning their behavior is fixed within a protocol revision, and both supplement the authorization of the core specification. They live in the GitHub repository `modelcontextprotocol/ext-auth`.